**Why Claude Code rejected my session name as empty**

*Question:* I pasted something after `/rename` and got told the name is empty. What are the rules here?

*Answer:* Claude Code cleans up the name you pass to `/rename`, the command that renames the current session. It caps the name at 200 characters, and it replaces control characters and most invisible characters with spaces. When that cleanup leaves the name empty, you see:

```
That name is empty once invisible characters are removed. Usage: /rename <name>
```

Type a name made of visible characters and try again. You can also run `/rename` by itself to have a name generated from the conversation history.